**Our support tool calls the Claude API with thinking on. My manager wants Claude's raw chain of thought scrolling on screen before the reply appears. Doable?**

Partly. An application on the Claude API can show a summary of Claude's thinking (the work it does before answering) as that summary streams in, and then show the answer. Anthropic's "Streaming thinking summaries" example demonstrates this pattern.

Tell your manager that the text is a summary: a different model writes it from the full thinking and keeps the key ideas. No `display` value returns the raw thinking; for that rare need, contact sales@anthropic.com. Avoid `"omitted"` for this design, because with it the API sends no thinking text ahead of a streamed answer. You pay for the full thinking with any `display` value.